A procurement specialist has three code review vendors on a shortlist, each with attractive numbers. She'd like to know how one of them suggests being judged.

Allis Yao, co-founder of cubic, an AI-powered code review platform that uses Claude, described her company's approach in Anthropic's case study. "We tell customers to do a two-week free trial and compare us against competitors," she said. For Yao, the evidence that counts is the purchase decision that follows: "The real data is when people choose to buy us over other tools."

She also made a claim about review quality: "We're catching more bugs and there's fewer false positives." A false positive is a flagged problem that turns out not to be one. These are the co-founder's own statements, and the side-by-side trial she described is the way cubic invites buyers to compare.